**Where does the Zoom plugin for Claude send you for official Android Meeting SDK material?**

It sends you to two places. The Zoom plugin is a partner-built Claude plugin in Anthropic's knowledge-work-plugins GitHub repository, meant for planning, building and debugging Zoom integrations. It ships a file called the Android Reference Map, which covers the Zoom Meeting SDK on Android and names two upstream locations:

- Docs: https://developers.zoom.us/docs/meeting-sdk/android/
- API Reference: https://marketplacefront.zoom.us/sdk/meeting/android/index.html

The two sit on different hosts, `developers.zoom.us` for the docs and `marketplacefront.zoom.us` for the API reference. Inside the repository, the map is at `partner-built/zoom-plugin/skills/meeting-sdk/android/references/android-reference-map.md`.